`AwsBackend` and `GoogleCloudBackend` are the two platform backends in the Anthropic Java SDK that are in beta. The first, from `com.anthropic:anthropic-java-aws`, supports Claude Platform on AWS. The second, from `com.anthropic:anthropic-java-google-cloud`, supports Claude Models on Google Cloud (Anthropic managed). A backend here means a platform-specific `Backend` implementation that an application passes to `.backend()` on `AnthropicOkHttpClient.builder()`.